`context-management-2025-06-27` is the beta header value that enables context editing, a beta feature of the Claude API. In the Anthropic Python SDK, it goes in the `betas` list of a call to `client.beta.messages.create`, alongside the usual `model`, `max_tokens` and `messages` arguments. This request uses the model `claude-opus-5-6`.

```python
client = Anthropic()

response = client.beta.messages.create(
    model="claude-opus-5-6",
    max_tokens=1024,
    messages=[{"role": "user", "content": "Hello, Claude"}],
    betas=["context-management-2025-06-27"],
)
```